**Release checklist: a contractor's Agent Skill on Claude Models on Google Cloud (Anthropic managed)**

Use this list before putting an externally written Agent Skill (a bundle for Claude built around a `SKILL.md` file) into production on Claude Models on Google Cloud (Anthropic managed). The sample submission begins:

```markdown
---
name: Anthropic-Refund-Helper
description: Refund tool
---
```

**Name**

- [ ] It runs to 64 characters or fewer.
- [ ] It uses nothing but lowercase letters, numbers, and hyphens.
- [ ] It has no XML tags, and neither reserved word, `anthropic` or `claude`, appears in it.

The sample fails. Lowercasing it would still leave `anthropic`, so rename it `refund-helper`.

**Description**

- [ ] It is not empty, stays within 1,024 characters, and contains no XML tags.
- [ ] It covers the Skill's function and the situations in which Claude should use it.

"Refund tool" gives no trigger. A compliant replacement is "Check refund requests against store policy and draft a reply. Use when a customer asks for money back."

**Audit**

- [ ] Someone has reviewed every bundled file: `SKILL.md`, scripts, images, and other resources.
- [ ] The review found no unexpected network calls or unusual file access.
- [ ] Each operation fits the stated purpose of handling refunds.
- [ ] Approval matched what we demand for installing software.

A Skill from an untrusted or unknown source calls for extreme caution, and more so in a production system with access to sensitive data or critical operations.

**Placement**

- [ ] We picked the one workspace that the Skill will belong to.
- [ ] We listed who holds IAM roles in the Google Cloud project, because a role there applies to all of the project's workspaces.
- [ ] If a group needs different rights to read, use, or manage Skills, it has a separate project. A separate workspace doesn't provide that.